**Building a dropdown of allowed values for each project tag key. Fetching the values fails for some keys with `tag_key_not_list`. Bug?**

That's expected behavior. The Claude Admin API for project tags (beta, header `ce-project-tags-2026-10-09`) returns the `400` error `tag_key_not_list` when the tag key takes any value. For such a key you can't list its values, and you can't add values to it either.

In your tool, a dropdown suits the keys that take only values on their list. For keys that return `tag_key_not_list`, accept the value as free input and set it directly on the project, with no step that adds it first. The value still has to follow the rules for tag values, or the API returns `invalid_tag_value`.